If all you want from Claude Managed Agents is for an agent's commands and file work to execute on your own machines, you can leave the API, agent loop, and storage with Anthropic by using self-hosted sandboxes. The answer changes once you have to hold agents, sessions, and session history in your own storage, or select the inference provider that receives model calls. Either of those needs points to hosting the service too, the option named self-hosted Claude Managed Agents.